**Glossary: six terms in the grading step of `/claude-api build-eval`**

The `/claude-api build-eval` workflow builds an eval (inputs, a runner and a grader) for an app that calls Claude. These terms come up when grading is designed and reviewed.

**`expected` field.** A value that most eval cases carry next to the input. It is not always a ground-truth answer, because the grading method decides its content: the literal target for a programmatic check, the baseline response for a pairwise comparison, and possibly per-case rubric text for a pointwise judge. The grader is chosen first, and the field's shape follows from it.

**Positives and negatives.** Cases where a condition holds and cases where it does not. A set containing both should not be summarized by accuracy alone.

**Confusion-matrix metrics.** Precision, recall and specificity. These are the metrics to propose for a set that mixes positive and negative cases.

**Side-channel metrics.** Operational measurements such as seconds per turn, cost per call and output tokens. The ones the app owner chose are recorded on every case, whichever method grades quality. Each keeps its own column beside the quality score and is not folded into it.

**Full viewer.** One form of `report.html`, the eval's report. Its Transcripts tab lets a reviewer click a case and see the full exchange (system prompt, every tool call and result, the model's response) next to the grade and the judge's reasoning.

**Lite report.** The other form of `report.html`. Every per-case row links to that case's trace file, and the reviewer opens the file to read the exchange there.